Claude Models on Google Cloud comes in two offerings, Anthropic managed and Google managed, and each supports fast mode for Claude Fable 5.2 (`claude-fable-5-2`). The setting is identical to the one used on the Claude API:

```text
speed: "fast"
```

Pricing is where the Google managed offering needs separate attention, because Google Cloud sets the prices on it.